**What `fetch_okta_token()` returns**

`fetch_okta_token() -> str` returns Okta's `access_token`, the JWT that serves as the identity token in Workload Identity Federation for the Claude API. In Python:

```python
import os
import httpx2

def fetch_okta_token() -> str:
    response = httpx2.post(
        f"{os.environ['OKTA_ISSUER']}/v1/token",
        data={
            "grant_type": "client_credentials",
            "scope": "anthropic.access",
            "client_assertion_type": "urn:ietf:params:oauth:client-assertion-type:jwt-bearer",
            "client_assertion": build_signed_client_assertion(),
        },
    )
    response.raise_for_status()
    return response.json()["access_token"]
```

`build_signed_client_assertion()` is a helper that you write to sign the assertion with the Okta app's private key. The returned string is not the Anthropic credential; it gets exchanged for a separate Anthropic access token.